Sellers on a used-camera marketplace describe their gear to a Claude assistant in text, then attach a photo of the lens. That upload fails with `thread_not_found` although the last reply came ten seconds earlier.

Expiry is only one cause of this 404 in message threads, the beta Claude Messages API feature (header `message-threads-2026-08-12`) that stores a conversation briefly on the server. New messages can add something the stored conversation can't take, and the first image in a conversation that had none is an example. The error also appears when the API didn't store the previous turn, for instance when a fallback model wrote it or it ended in a tool call cut off by `max_tokens`.

The response names no cause. The marketplace recovers by sending the full conversation from its own copy, photo included, with `system` and `tools` and `"thread": {"type": "create"}`.